An invoice-categorizing tool for freelancers passes a low randomness setting on every Claude request, a line that was copied from call to call long ago. While upgrading to the `anthropic` Python SDK 1.x, its developer asks whether the setting can be kept through some side door.

The default answer is to delete it: `temperature`, `top_p` and `top_k` must be removed from SDK calls on 1.x. Moving one into `extra_body` makes sense only when three conditions all hold. The code still sends API version `2023-06-01` after the upgrade (1.x sends that version, whereas 2.x sends `2026-10-21`), the call pins an older model, and the call visibly depends on the setting. In that case the argument becomes:

```python
extra_body={"temperature": 0.2}
```

A value copied around by habit does not show visible dependence, so the invoice tool drops it. Any real reliance on sampling parameters is a decision to raise with the project's owner.